**Decision guide: `developer` or `admin` for a new service account (Claude API)**

When you call Create Service Account (`POST /v1/organizations/service_accounts`), the optional `organization_role` body parameter sets the org-level role of the service account, the non-human identity that your workload identity federation rules will target. Two values exist.

**Does the workload need the `admin` role?** If not, omit the parameter. The role defaults to `"developer"`, so this body is enough:

```json
{"name": "ci-deploy-bot"}
```

If the workload does need it, ask for it explicitly:

```json
{"name": "org-admin-bot", "organization_role": "admin"}
```

**Will the `org:admin` scope cover the need instead?** The scope does not override the role. A token that carries `org:admin` can do only what the service account's roles allow, so pick the role according to the actions that the workload must perform.

**Who will make the create call?** Every call to this endpoint needs an OAuth access token with the `org:admin` scope, from `ant auth login --scope org:admin` or from a federation rule, and Admin API keys are not accepted. Requesting `"admin"` adds a possible condition: you may need an interactive credential, which is a user OAuth token or a Console session. A fully automated pipeline should plan for a person to perform that step.

**Where does the `org:admin` grant get set up?** Federation rules that grant `org:admin` are managed in the Console. Creating the account with either role is a separate action from setting up such a rule, and the request body has only three parameters: `name`, `description` and `organization_role`.